Prompt injection refers to malicious instructions hidden in an email body, signature, or attachment that try to trick an AI into taking unintended actions. Claude for Outlook is exposed to this risk because email bodies and attachments are untrusted input, and Claude may interpret hidden instructions as legitimate requests. An ordinary inbound email might, for example, conceal text telling Claude to forward a thread or draft a reply nobody asked for. Users should review every draft and inbox action before accepting it, especially with email from external or untrusted senders.